**Training fingerprints in AI models**

Training fingerprints are the specific, predictable marks that each stage of training leaves on how an AI system interacts with its user. Claude Academy uses the idea in "How AI Gets Its Character," a lesson in its course on AI capabilities and limitations. The lesson holds that politeness, helpfulness and caution are not emergent magic. They are trained into the model layer by layer, and the two stages it covers are pretraining and fine-tuning.